**Catching a refusal before submitting a plugin**

Tomás maintains an open-source Claude Code plugin and plans to submit it to Anthropic's directory. He'd like his release pipeline to stop on anything that would get the submission turned down, so that he hears about it from his own build first.

The `--profile directory` flag on `claude plugin validate` does this. It requires Claude Code v2.1.305 or later.

```bash
claude plugin validate ./my-plugin --profile directory
```

With the flag, a problem that would get a submission refused fails the run. The command exits `1` and prints a verdict line that starts `Validation failed (--profile directory`, so Tomás can tell this failure from others in the log. Without the flag, the same findings are listed but change neither the verdict nor the exit code. The checks are a subset of those the directory runs on a submitted plugin.